**Q: Two small things about the computer-use-best-practices demo: what controls that token line printed after every turn, and how do I pass a model that `--model` doesn't list?**

Each has a field on the `Config` dataclass in `constants.py` of this anthropics/claude-quickstarts demo. `print_usage`, which defaults to `true`, prints the per-turn `[usage]` line with token counts and cache efficiency. `extra_models`, which defaults to the empty tuple `()`, lists additional model IDs that `--model` will accept, such as older or beta models that aren't in the built-in enum. The built-in choices are `claude-haiku-4-5`, `claude-sonnet-4-6`, `claude-opus-4-6` and `claude-opus-4-7`. To add another ID, put it in a TOML file and point `CU_CONFIG` at that file:

```toml
extra_models = ["some-beta-model"]
```